**Q: I came across "Minutes Conversation Memory" while browsing Claude plugins. What is it, in plain terms?**

A: Minutes Conversation Memory is a plugin in the Claude marketplace on claude.com. Its listing calls it "the private, owned conversation-memory layer for AI." It works with three kinds of spoken material: meetings, voice memos and dictation. According to the listing, Minutes records, transcribes and searches all of them entirely on your own machine, and any AI that you connect can then recall them. The output is plain markdown that you keep, and the listing says it needs no cloud and no API key.